`display_name` is an optional body parameter of the Claude API's Update a Telemetry Destination endpoint (`POST /v1/organizations/telemetry_destinations/{destination_id}`). It gives the destination, an organization's OpenTelemetry export target, a new human-readable name. The string must be 1 to 255 characters long. Passing `null` clears the name, and omitting the field leaves the stored name as it is.

```json
{"display_name": "Staging collector"}
```